**Q: Claude Code was reacting to my MCP build events all afternoon and then went quiet. Why? And how do I cancel a subscription on purpose?**

The likely cause is a built-in limit: Claude stops responding to events after 20 responses without a message from you. Send any message and it resumes.

To end a subscription deliberately, you can ask Claude to stop it, or run `/tasks`, select the subscription, and press `x`. Exiting Claude Code ends it as well, and so does running `/clear`, which is worth checking if you cleared the conversation earlier. MCP events, where Claude acts on events from a connected MCP server, are in public beta, require Claude Code v2.1.345 or later, and may change.